**When suggested fixes arrive from the Claude Security GitHub Action**

About 9 to 13 minutes after the first review, on a small pull request, a second review brings suggested fixes. They are written by AI agents and need a review before being committed. The job below produces them by running the first job's steps again with that job's `report` output. In the GitHub Action of the Claude Security plugin for Claude Code, the input behind this is `suggest_patches: later`; the value `"false"` omits fixes.

```yaml
claude-security-fixes:
  needs: claude-security
  if: ${{ !cancelled() && needs.claude-security.outputs.report != '' }}
  runs-on: ubuntu-24.04
  timeout-minutes: 240
  steps: *steps
```